Kenji runs the same Go reporting job on a test server and a production server, each with its own key for Claude. His workaround is a helper function that looks up an environment variable and hands the value to the client, and he copies that helper into every new project.

The Anthropic SDK for Go already does this lookup. When no key is supplied, the API key defaults to the `ANTHROPIC_API_KEY` environment variable, which is read with `os.LookupEnv("ANTHROPIC_API_KEY")`. Kenji can set that variable on each server, delete his helper, and create the client without a key option:

```go
client := anthropic.NewClient()
```

The option `option.WithAPIKey`, from the package `github.com/anthropics/anthropic-sdk-go/v2/option`, is needed only when a program passes the key explicitly, as in `anthropic.NewClient(option.WithAPIKey("my-anthropic-api-key"))`.